One service in a system might send its Claude requests with the OpenAI SDK. Those requests fall outside OpenTelemetry SDK tracing, whose coverage stops at clients using the Anthropic SDK. To trace them, set up API tracing, the option that comes from the Claude API and covers any client. It gives that coverage when used alone and also when SDK tracing runs next to it for the services that do use the Anthropic SDK.